# Decision guide: self-hosted work items in the Claude API

This guide covers common questions about the beta Environments Work endpoints of the Claude API, which manage the work items in an environment.

**Should my code poll for work, acknowledge it or send heartbeats?**
You do not need to call those endpoints directly. The SDKs and CLI provide a pre-built environment worker for orchestrating sessions with self-hosted sandbox environments, and it calls Poll for Work, Acknowledge Work and Record Heartbeat automatically. The three endpoints are documented as a reference.

**A work item has to end. Which kind of shutdown applies?**
Stop Work is `POST /v1/environments/{environment_id}/work/{work_id}/stop`, and it initiates a graceful or a forced shutdown. The choice is made with `force`, an optional boolean in `BetaSelfHostedWorkStopRequest`.

- If the work must stop immediately, set `force` to true, which skips graceful shutdown.
- Otherwise leave `force` out, since its default is false.

**A heartbeat came back with HTTP 412. What happened?**
The error code `heartbeat_precondition_failed` has status 412. It signals a mismatch between `expected_last_heartbeat` and the stored heartbeat, which means another worker may hold the work item's lease. The error's `details` field, a `BetaHeartbeatPreconditionFailedErrorDetails` object, is the place to look next.

**Which states can a work item be in?**
`BetaWorkLeaseState`, the object describing a lease as the server holds it, reports the item's current state in its `state` field. There are five values: `"queued"`, `"starting"`, `"active"`, `"stopping"` and `"stopped"`.